**Declaring a Python skill script's dependencies inside the file**

A Python script bundled with an Agent Skill can import a third-party library without a separate install step by listing it in a commented TOML block in the file.

```python
# /// script
# dependencies = [
#   "beautifulsoup4",
# ]
# ///

from bs4 import BeautifulSoup
```

Running `uv run scripts/extract.py`, the recommended method, builds an isolated environment, installs what the block lists, and executes the code. An alternative is `pipx run scripts/extract.py`. The standard behind this block is PEP 723, Python's format for inline script metadata.